The bid comparison reply in Claude for Manufacturing's supplier-quote-request skill is a short summary in prose. It gives the recommendation, the tradeoff, the open requirements and the next-step question, and it has no tables because the table is on the saved comparison page. It also includes every draft email in full between its delimiters, since a draft is something the buyer sends. A question about the bids, such as "walk me through Example Plating at 200", is answered in the reply in full.